Keeping a Claude API integration steady while Anthropic updates its pre-built Agent Skills comes down to naming one exact version. Those Skills, which are Anthropic-managed bundles of instructions, scripts and resources, gain a new version whenever an update is released. The value to specify looks like a date, such as `20251013`, since date format is the versioning scheme for Anthropic Skills. It differs from the scheme for custom Skills, whose version IDs are auto-generated and look like `skver_01AbCdEfGhIjKlMnOpQrStUv`.